`"organization"` and `"organization_role"` are two distinct `type` values in the response of the Claude Compliance API's List project collaborators endpoint. An entry with `type: "organization"` is a grant to an entire organization, whose UUID is given in `organization_uuid`. An entry with `type: "organization_role"` is narrower: it grants the project role to all organization members who hold one specific org-level role, and its `organization_role` field names that org-level role.